A demo of a city library's reading-recommendation bot is set for Thursday, and the presenter wants the Claude Console on screen. Google currently blocks her from it. The help-desk volunteer she asked can't find the app and may lack the rights to change it.

Three details settle the request for Claude Models on Google Cloud (Anthropic managed), whose Claude Console Google treats as a third-party app. First, the person making the change must be an administrator with the **Service Settings** privilege. Second, in the Google Admin console, that administrator goes to **Security > Access and data control > API controls**, clicks **Manage App Access**, then **Configure new app**, and searches for this client ID:

```text
713353885684-ipfv4m15r2hpjl35kb76napu1lghk3mc.apps.googleusercontent.com
```

Third, changes can take up to 24 hours to take effect, so the work should be finished at least a day before the demo.